How a person signs in to Claude for Excel, PowerPoint, Word, or Outlook decides which identity attributes reach your OpenTelemetry collector on the turn's root span, `agent.query`. A Claude account sign-in sends the full set: `user.email`, `user.bucket`, the account UUID in `user.account_uuid`, the organization UUID in `organization.id`, the subscription tier in `org.rate_limit_tier`, and `org.type`. A Claude for Government sign-in sends these except `org.rate_limit_tier`. An Enterprise Admin Console sign-in yields just `user.email`, `user.bucket`, and `user.account_uuid`. Other direct-provider users send none of the six.